A game studio's IT lead, Henrik, wants researchers to have a model that contractors don't get. One staff member belongs to both groups, and Henrik can't tell which set of models she would end up with in Claude Code.

On a Claude Enterprise plan, organization model restrictions work at two levels, and Claude Code needs v2.1.187 or later. Disabling a model at the organization level takes it away from members, with one exception: in Chat and Cowork, the setting for **Auto** can override that. Role-level access is the finer tool, granting different models to different custom roles.

Henrik's case calls for role-level access, with the extra model granted to the researcher role only. For the person holding both roles, access adds up. A member with several roles can use any model that at least one of those roles grants, so she gets the researchers' model.